A platform engineer has inherited a Terraform configuration and wants it to see which agents already exist, so that she can refer to them without copying identifiers by hand.

The Anthropic Terraform provider, from the GitHub repository anthropics/terraform-provider-anthropic, has a data source for this named `anthropic_beta_bedrock_agents`. It returns a list of agents in its `items` attribute. That attribute is read-only, so she reads values from it and does not set it.

```hcl
data "anthropic_beta_bedrock_agents" "existing" {}

output "agents" {
  value = data.anthropic_beta_bedrock_agents.existing.items
}
```

The provider manages an Anthropic organization and its Claude Managed Agents resources as code. It is in public beta, and Anthropic warns that breaking changes may require updates to a configuration. `terraform init` installs it from the Terraform Registry when the configuration uses `source = "anthropics/anthropic"`, the only official source address.